**Reference card: match what is filling the window to a Claude Platform feature**

Use this card when a Claude API application runs short of context window, the working memory that holds conversation history and new output. Identify where the pressure comes from, then read the matching entry.

**The whole conversation keeps getting long.**
Feature: server-side compaction.
Choose it when conversations come near the window limit as a matter of routine.
Availability: beta, on Claude 4.6 and later models and Claude Mythos Preview.
Example: a writing assistant whose users revise one manuscript across a very long chat.

**Stale tool output dominates.**
Feature: context editing, tool result clearing strategy.
Choose it for agentic workflows in which old tool results pile up; the strategy clears them.
Example: a research agent that has fetched many pages and no longer needs the early ones.

**Thinking from past turns is still in context.**
Feature: context editing, thinking block clearing strategy.
Choose it to manage thinking blocks left by earlier turns.
Example: a multi-turn planning assistant on a model that keeps previous thinking blocks.

**The work continues in a new session.**
Feature: the memory tool's multisession pattern.
Choose it as a concrete approach for agents that span multiple sessions. Design the agent's state artifacts, the records it leaves for the next session, so that context recovery is fast when that session starts.
Example: a coding agent that stops in the evening and resumes the next morning.

**Order of consideration.** Compaction is the primary strategy for long-running conversations and agentic workflows. Context editing comes in when the need is more specialized, as in the second and third entries.